Oluwaseun wrote one typed helper to handle paged results in his admin console. It worked for events and deployments, but his type checker complained when he handed it the list of agent sessions.

The cause is a different page type in the Anthropic Python SDK's beta Managed Agents methods. `client.beta.sessions.list(**params)` calls GET `/v1/sessions` and returns `SyncBidirectionalPageCursor[BetaManagedAgentsSession]`. The lists for session events, session resources, session threads, environment work and deployments return `SyncPageCursor` instead.

```python
sessions = client.beta.sessions.list(**params)
# SyncBidirectionalPageCursor[BetaManagedAgentsSession]

events = client.beta.sessions.events.list(session_id, **params)
# SyncPageCursor[BetaManagedAgentsSessionEvent]

deployments = client.beta.deployments.list(**params)
# SyncPageCursor[BetaManagedAgentsDeployment]
```

Here `client` is the SDK client and `params` stands for request parameters. His helper's annotation needs to accept both page types, or the session list needs a function of its own.